Add-on AI features took one work management company only so far before it hit a ceiling, so it rearchitected its product from the ground up so that people and AI agents collaborate, with Claude at the core. That company is monday.com. Its move to an agent-first product built on a human-agent collaboration model is described by Aleksandra Todorova in a claude.com article published on August 20, 2026.